**Worked example: storing a static bearer token for an MCP server with the Claude API**

The Managed Agents beta of the Claude API keeps credentials in vaults. One credential type, `static_bearer`, pairs a bearer token with the URL of the MCP (Model Context Protocol) server it authenticates against. To add one, send `POST /v1/vaults/{vault_id}/credentials`, the Create a Credential endpoint:

```bash
curl https://api.anthropic.com/v1/vaults/$VAULT_ID/credentials \
    -H 'Content-Type: application/json' \
    -H 'anthropic-version: 2026-10-21' \
    -H 'anthropic-beta: managed-agents-2026-04-01' \
    -H "Authorization: Bearer $ANTHROPIC_API_KEY" \
    -d '{
          "auth": {
            "token": "bearer_exampletoken",
            "mcp_server_url": "https://example-server.modelcontextprotocol.io/sse",
            "type": "static_bearer"
          },
          "display_name": "Example credential",
          "metadata": {
            "environment": "production"
          }
        }'
```

The body has three top-level keys. `auth` carries the token, the server URL and the credential type, `display_name` gives a human-readable label, and `metadata` holds arbitrary key-value pairs.

Success comes back as HTTP 200 with a JSON credential object. For this static bearer request it has nine fields: `id`, `archived_at`, `auth`, `created_at`, `metadata`, `type`, `updated_at`, `vault_id` and `display_name`.

Compare the `auth` that was sent with the `auth` that returns:

```json
"auth": {
  "mcp_server_url": "https://example-server.modelcontextprotocol.io/sse",
  "type": "static_bearer"
}
```

Three keys went in and two came out. The `token` is absent because the API never returns sensitive credential fields in a response.

The JSON body and the first three headers (`Content-Type`, `anthropic-version` and `anthropic-beta`) carry over unchanged to Claude Platform on AWS and to Google Cloud (Anthropic managed). On those platforms the URL, the authentication and the way the workspace is given are what change.